The user profile ID is part of routing for a platform that offers zero data retention (ZDR) on Covered Models through separate Claude Console workspaces (Legacy ZDR). The platform sends the customer's user profile ID with every request it makes on that customer's behalf. It also marks the customers who are eligible for ZDR on their profiles. Both steps are done in addition to choosing the right workspace for each Covered Model request.